Priya runs observability for a platform team. She committed variables to a project's Claude Code settings so that everyone who cloned the repository would export usage data to her collector. After colleagues updated, the data stopped arriving.

The cause is a change in Claude Code 2.1.282 (September 24, 2026). Project and local settings began to ignore OpenTelemetry variables that turn on export, set its endpoint, or capture content. `CLAUDE_CODE_ENABLE_TELEMETRY` and the `OTEL_LOG_*` variables are examples.

That release also added ways to see what happened. A startup notice listed the telemetry variables in a project's settings files that were ignored or that turned telemetry off, and matching entries appeared in `/status` and in this command:

```
claude doctor
```

Priya can use any of the three to learn which of her variables were ignored.